A release engineer has a custom Claude Code command containing a `!` shell line, which runs a shell command using the command's arguments. His CI script pipes a multi-word argument into `claude -p`. After an update, the logs showed the shell line being handled by Claude instead of running as before.

Claude Code 2.1.348 (December 15, 2026) changed this for `claude -p` and piped runs. In skills and commands, `!` shell lines that use piped arguments beyond one plain word are left for Claude to run.

A single plain word, such as a short branch name, falls outside the change. For longer arguments that he trusts, the fix is to pass them in the prompt instead of through the pipe. He edits the CI script so the argument is part of the prompt given to `claude -p`.